A line such as "You will regain access on 2026-09-01 at 00:00 UTC." at the end of a Claude API error tells the reader when paused usage comes back. The text before it says that the organization crossed its monthly API usage threshold, which is set according to its API tier, and the first words are "You have reached your API usage limits". This wording is the message of the HTTP 429 error for a reached monthly spend cap.